**Why did Claude give me a still picture instead of sliders?**

*A classmate got a visual with controls from Claude. I asked about the same topic and got a static image. I figured it was random.*

The wording of the prompt shapes the result. When Claude builds a visual inline in a chat answer, words like "interactive," "let me adjust," or "something I can play with" steer it toward sliders and controls. A plainer description tends to get a static image, which may be what happened to you. Ask again with that kind of language. A phrase such as "interactive, dynamic visualization" is what gets a mechanism that you can run yourself.